An outdated SDK or CLI baked into a container image is one of two things to check when a self-hosted Claude Managed Agents worker demands the environment key; the other is the per-session secret in `ANTHROPIC_WORK_SECRET`. Supplying the key is not the remedy, as it reaches all of the environment's sessions. Working without it is supported starting with Go SDK 1.72.0, TypeScript SDK 0.125.0, Python SDK 1.5.0 and `ant` CLI 1.32.0.